On Claude Platform on AWS, async tools in Claude Managed Agents are in beta and support 11 models: Claude Fable 5.2, Claude Fable 5.1, Claude Fable 5, Claude Opus 5.6, Claude Opus 5.5, Claude Opus 5, Claude Opus 4.8, Claude Sonnet 5.6, Claude Sonnet 5.5, Claude Sonnet 5, and Claude Haiku 5.5. With async tools turned on, the agent can keep working and respond to messages while its tool calls run.